**Q: Our cost spreadsheet has $10 in and $50 out per million tokens. Do those numbers still apply after we switch to Claude Fable 5.2?**

Those are the Claude Fable 5.1 rates, and Claude Fable 5.2 is cheaper on both. Input drops from $10 USD to $8 USD per million tokens, and output drops from $50 USD to $40 USD per million tokens.

| Per million tokens | Claude Fable 5.1 | Claude Fable 5.2 |
| --- | --- | --- |
| Input | $10 USD | $8 USD |
| Output | $50 USD | $40 USD |

At those rates, 10 million input tokens plus 1 million output tokens cost $150 USD on Claude Fable 5.1 and $120 USD on Claude Fable 5.2, assuming identical token counts.